**Fraud detection with Claude in Bedrock: two time scales**

Chapter 4 of Anthropic's financial services guide to building autonomous AI agents names four high-impact use cases: fraud detection and prevention, customer service automation, portfolio optimization and advisory, and code modernization. Fraud comes first. The guide frames the problem as a team that must analyze millions of transactions in real time while fraudsters keep changing tactics, and its design works on two time scales.

The fast scale is real-time transaction monitoring. According to the guide, Claude in Bedrock processes millions of transactions per second with sub-100ms response times. The architecture pairs Bedrock's streaming inference with Amazon Kinesis Data Streams to analyze transaction patterns, merchant profiles and customer behavior. Two more AWS services have defined jobs: AWS Lambda triggers Claude's analysis on high-risk transactions, and Amazon DynamoDB maintains real-time fraud scores. The guide says this enables instant decisions that balance security with customer experience.

The historical scale is pattern recognition and anomaly detection, which the guide presents as going beyond traditional rule-based systems. Here Claude uses Bedrock's batch inference to analyze historical data in Amazon Simple Storage Service (Amazon S3) and identify emerging fraud patterns. Those insights are then deployed through real-time monitoring agents, so findings from past data inform live monitoring.

Unstructured data also enters the system. The guide lists customer communications, social media signals and dark web intelligence, and describes the result as "an adaptive fraud detection network."